**Q: Our batch job uploads an input file for every Claude Managed Agents session, and the uploads are still there after the sessions are gone. Bug?**

That's the intended behavior. A file from `client.beta.files.upload({ file })` isn't garbage-collected with the session it was mounted into. Session creation makes a session-scoped copy with its own `file_id`, and only that copy is cleaned up along with the session. The original remains until you remove it yourself.

Hold on to the upload's ID and delete the file once you no longer want it. In TypeScript:

```ts
const uploaded = await client.beta.files.upload({ file })
// ... create and run the session ...
await client.beta.files.delete(uploaded.id)
```

Use `uploaded.id` for this, since `session.resources[0].file_id` identifies the copy.